# Timeline of One RTMS Stream in a `@zoom/rtms` App

This timeline follows a single Zoom RTMS media stream through the complete example in the SDK Quickstart of the partner-built Zoom plugin's RTMS skill. The example tracks its clients in a `Map` named `clients`.

**1. A start webhook arrives.** The event is `meeting.rtms_started`, `webinar.rtms_started` or `session.rtms_started`. The handler reads the stream ID from `payload.rtms_stream_id`.

**2. The duplicate check runs.** If the map already has that stream ID, the handler stops there, which prevents a second connection to the same stream.

```javascript
if (clients.has(streamId)) {
  console.log('Already connected to this stream');
  return;
}

const client = new rtms.Client();
clients.set(streamId, client);
```

**3. The client joins.** With its callbacks registered, the client calls `client.join(payload)`, and `onJoinConfirm(reason)` reports the confirmation.

**4. The session runs.** Real-time speech-to-text from Zoom reaches `onTranscriptData`, and chat messages reach `onChatData`. Each passes `(buffer, timestamp, metadata)`; the app decodes the buffer with `toString('utf8')` and finds the speaker or sender in `metadata.userName`. Meanwhile, `onParticipantEvent(event, timestamp, participants)` reports participant events, `onActiveSpeakerEvent(timestamp, userId, userName)` reports a new active speaker, and `onSharingEvent(event, timestamp, userId, userName)` reports that screen sharing started or stopped.

**5. The stream ends.** A stop webhook is one of `meeting.rtms_stopped`, `webinar.rtms_stopped` or `session.rtms_stopped`. The handler looks up the client, calls `client.leave()` and deletes the map entry. Cleanup also happens in `onLeave(reason)`, the callback for the end of the session:

```javascript
client.onLeave((reason) => {
  console.log(`Left meeting: ${reason}`);
  clients.delete(streamId);
});
```